**Worked Example: Opening "Acme v. Us 2026" with `/matter-intake`**

An in-house lawyer using the litigation-legal plugin from Anthropic's claude-for-legal repository has a new contract dispute. Saying "intake this matter" would suit the `matter-intake` skill, and so would typing `/matter-intake` with the optional matter name.

**Identification.** The matter name is "Acme v. Us 2026" and the counterparty is Acme. The lawyer picks `contract` from the matter types, the others being `employment`, `ip`, `regulatory`, `investigation`, `product` and `other`. For jurisdiction she names the court, where another matter might name an arbitration forum or regulatory body.

**Role.** Suppose her practice profile, the plugin's `CLAUDE.md` file, sets `## Side` to `defense`. The skill tells Claude to pre-fill the role from that default and confirm it, and she confirms `defendant`. Had the setting been `varies by matter`, Claude would be told to ask cold.

**Conflicts.** Her profile declares the method `outside-counsel`, so the record uses that value. It names the firm that cleared the matter and gives the date as YYYY-MM-DD. The checked-against list covers the counterparty, known affiliates, adverse counsel if known and key witnesses. The notes field holds items flagged but cleared, such as the skill's own example: "Smith on our board sat on counterparty's board 2019–2021 — cleared as non-overlapping to this matter".

**Outcome.** With the status `cleared`, the intake proceeds. A `pending` status would also let it continue, but with prominent flags in the narrative file `matter.md` and the matter's log row, repeated on each `/matter-update` and in `/portfolio-status` until resolved.